Forty messages into troubleshooting an office network, a support assistant on Claude Fable 5.2 finally receives the full router logs and needs to think harder. The conversation so far sits in the prompt cache, and the developer wants to turn thinking up without losing it.

Per-message effort does this. It is a beta feature that changes the effort level, the setting for how much the model thinks, within a conversation and keeps the prompt cache. Requests use the `mid-conversation-output-config-2026-07-01` header. A change holds until another one replaces it, so after the log analysis the assistant stays at the raised level unless the developer sends a second change to bring it down.

Availability depends on the platform. Where per-message effort isn't offered, the developer sets a new top-level `effort` value on the next request, accepting that this can invalidate the cached messages.